**One long policy document is inlined in every Claude API request we send. I could cache it or delete it. Do both savings go in the plan?**

List both levers, but never add them at full size. They claim the same tokens, which makes their savings ceilings (the most each could save) mutually exclusive: a deleted document has nothing left to cache.

The method has three steps:

1. Compute each ceiling unconditionally, as though no other lever existed.
2. Rank the levers by those ceilings.
3. Deflate each one for its overlap with the levers ranked above it.

If deletion ranks higher, the document's tokens come out of the caching figure. Handled this way, the shortlist's total can never exceed the bill.